# Code Review: Porting a Claude curl Script from Amazon Bedrock to Claude Platform on AWS

**Goal of the change:** move a Claude Messages API call from Amazon Bedrock to Claude Platform on AWS.

The original Bedrock script posted to `https://bedrock-mantle.$AWS_REGION.api.aws/anthropic/v1/messages` and signed with `--aws-sigv4 "aws:amz:$AWS_REGION:bedrock-mantle"`. The author replaced only the host:

```bash
curl https://aws-external-anthropic.$AWS_REGION.api.aws/anthropic/v1/messages \
    -H 'Content-Type: application/json' \
    -H 'anthropic-version: 2026-10-21' \
    --aws-sigv4 "aws:amz:$AWS_REGION:bedrock-mantle" \
    --user "$AWS_ACCESS_KEY_ID:$AWS_SECRET_ACCESS_KEY" \
    -H "x-amz-security-token: $AWS_SESSION_TOKEN" \
    --max-time 600 \
    -d '{"max_tokens": 1024, "model": "anthropic.claude-opus-5-5",
         "messages": [{"content": "Hello, world", "role": "user"}]}'
```

**Lines that can stay.** Both platforms' examples use AWS SigV4 signing with an access key, a secret key and a session token. The `--user` option and the `x-amz-security-token`, `Content-Type` and `anthropic-version: 2026-10-21` headers therefore carry over unchanged.

**Requested changes.**

1. The path still has Bedrock's `/anthropic` segment. Claude Platform on AWS uses `/v1/messages`.
2. The signing service name is still `bedrock-mantle`. It should be `aws-external-anthropic`.
3. The model ID keeps the `anthropic.` prefix seen in the Bedrock form. Claude Platform on AWS uses the plain `claude-opus-5-5`, as does Google Cloud (Anthropic managed).
4. The `anthropic-workspace-id` header, which selects a Workspace by its ID, is missing. Of the two AWS examples, only the Claude Platform on AWS one sends it.

**Revised version:**

```bash
curl https://aws-external-anthropic.$AWS_REGION.api.aws/v1/messages \
    -H 'Content-Type: application/json' \
    -H 'anthropic-version: 2026-10-21' \
    --aws-sigv4 "aws:amz:$AWS_REGION:aws-external-anthropic" \
    --user "$AWS_ACCESS_KEY_ID:$AWS_SECRET_ACCESS_KEY" \
    -H "x-amz-security-token: $AWS_SESSION_TOKEN" \
    -H "anthropic-workspace-id: $ANTHROPIC_AWS_WORKSPACE_ID" \
    --max-time 600 \
    -d '{"max_tokens": 1024, "model": "claude-opus-5-5",
         "messages": [{"content": "Hello, world", "role": "user"}]}'
```